Old and new workspaces run side by side for a while in some rollouts of Enterprise Frontier Safeguards (EFS), the beta on Claude Platform on AWS. The existing ones keep serving real traffic until the setup check is complete on the new one, which had the EFS card selected at creation. Before the bucket selection takes effect, the new workspace's Sealed Safety Data, meaning its encrypted prompts, responses and model reasoning, might reach Anthropic-managed storage. Organizations with a Legacy Zero Data Retention (ZDR) arrangement have to follow this path, and that storage risk applies to them too.